**Whose token goes on the user profile lookup?**

*My assumption: to read `GET /v1/user_profiles/{id}` in Claude Platform OAuth linked billing, I authenticate as the customer. Correct?*

No. You authenticate as your app's operator service account. Your workload gets that account's access token through Workload Identity Federation, and the federation rule that issues it must have the `workspace:developer` scope, which is the default.

One trap applies when you test with cURL. If you store the token in the `ANTHROPIC_AUTH_TOKEN` environment variable, set that variable only where cURL runs. The Anthropic SDK and CLI read it too, and they would use its value in place of federation. Claude Platform OAuth is in beta, and its behavior can change.